A federation profile is the file that lets the Anthropic Terraform provider authenticate to the Claude API from a pipeline through Workload Identity Federation. It names four things: the federation rule, the service account, the organization and the file that holds the workload's identity token. The profile is saved as `configs/<name>.json` in the configuration directory, and the job selects it by setting `ANTHROPIC_PROFILE` to `<name>`. Two things come before it: federation must be set up with a service account, an issuer and a rule, and the job must write its identity token to that file.